**`anthropic.BetaFileUploadParams` and its `File` field**

`BetaFileUploadParams` is the parameter struct for `client.Beta.Files.Upload`, the Anthropic Go SDK's beta call for uploading a file that a Claude Managed Agents session will use. Its `File` field takes an opened file, such as the value that `os.Open("data.csv")` returns. The upload's result has an `ID`, which identifies the file when it is mounted in a session.

```go
csvFile, err := os.Open("data.csv")
if err != nil {
    panic(err)
}
defer csvFile.Close()

file, err := client.Beta.Files.Upload(ctx, anthropic.BetaFileUploadParams{
    File: csvFile,
})
if err != nil {
    panic(err)
}
fmt.Printf("File ID: %s\n", file.ID)
```